`user_id` is the field that identifies the person behind an entry with `type: "user"` in the response of the Claude Compliance API's List project collaborators endpoint. Such an entry describes an individual user granted a role on a Claude project. The field holds a tagged ID as a string, with one exception: it is null when that user's account has since been deleted. Code that reads `user_id` therefore has to accept both a string and null.